Transcripts and Safety Cases are the records that a customer's team can read when the customer holds their own Enterprise Frontier Safeguards (EFS) bucket. Transcripts are readable copies of prompts and responses. These two kinds of record show part of the text of the prompts and instructions that the platform includes in that customer's traffic.